# Worked example: following one workflow run from start to finish

In Claude Managed Agents (beta), a workflow run is background work started by the session's agent. The run executes a plan, which is a program the agent wrote. Suppose a session's event list, fetched from `GET /v1/sessions/{session_id}/events`, contains this sequence with one shared `workflow_run_id`:

1. `workflow_run.created`
2. `workflow_run.status_running`
3. `workflow_run.phase_started`
4. `workflow_run.status_idle`
5. `workflow_run.status_running`
6. `workflow_run.phase_ended`
7. `workflow_run.status_ended`

Event 1 occurs once per run and precedes all of the run's other `workflow_run.*` events. Here its `name` is "Changelog draft", its `description` is `null` because the agent supplied none, and `phases` lists "Collect" and then "Write", in the plan's order. Had the agent not named the run, the server would have assigned the `name`.

Event 2 shows the run beginning to execute. A run that starts idle would have emitted `workflow_run.status_idle` first.

To learn which phase event 3 opened, match its `workflow_run_phase_id` against the `id` values in the `phases` array of event 1. In this run it points to "Collect".

Events 4 and 5 are a pause and a resumption. The idle event is emitted each time the run goes idle, whatever the cause, and the running event is emitted on each resume. If the run had ended during the pause, event 5 would be missing.

Event 6 closes "Collect". Event 7 is emitted once and is always the last of the run's events. Its `result.type` here is `stopped`, meaning the agent stopped the run. The other possible values are `completed` and `error`.